An invoice-matching agent trims and rewrites old tool results between steps, and its developer wants each request to carry the whole conversation rather than point back to a stored one. Inspecting the traffic shows later requests holding only the newest messages.

The agent is built on the SDK's beta tool runner, which uses a message thread by default. Message threads are a Claude API beta (header `message-threads-2026-08-12`) in which the server keeps the conversation for a short time and later requests reference the previous response `id`. The default is switched off when the runner is created:

- Python: `tool_runner(..., thread=False)`
- TypeScript: `toolRunner({ ..., thread: false })`
- C#: `ToolRunner(parameters, tools, thread: false)`
- Go: `BetaToolRunnerParams{DisableThread: true}`
- Java: `ToolRunnerCreateParams.builder().thread(false)`
- PHP: `toolRunner(..., thread: false)`
- Ruby: `tool_runner(..., thread: false)`

Threads shrink requests and keep time to first token lower in long agent loops, so the runner gives that up.